**Two "audience" fields in Keycloak. Same URL in both?**

No. In a realm that accepts grants from self-hosted Claude Managed Agents, they take different values.

| Where | Field | Value |
| --- | --- | --- |
| Deployment's client, **Advanced** tab | **Custom audience mapping**, from the provider | The realm's issuer URL, such as `https://keycloak.example.com/realms/tickets` |
| Each client scope, **Mappers** tab | **Audience** mapper, **Included Custom Audience** | The MCP server's URL |

The first points at Keycloak itself and is set once during realm setup. The second points at the MCP server and repeats for every scope. They also fail differently in testing: in the session's deployment log, a changed mapping value must produce an `answer` of `invalid_grant`, while a changed mapper URL must produce `did not accept`.